Numeric bounds, step sizes and string lengths share one fate when a PHP class becomes the schema for Claude's structured outputs, the feature that fits a response to a JSON schema. They are absent as schema keywords, present as text in the field's description, and tested on the response once it arrives.

```php
#[Constrained(minimum: 15, maximum: 120, multipleOf: 15)]
public int $meetingMinutes;
```

The Claude PHP SDK does that testing itself. It calls these SDK-validated constraints, and `#[Constrained]` has five: `minLength`, `maxLength`, `minimum`, `maximum` and `multipleOf`.